**Decision guide: tenant setup wizard or full admin portal in Claude for Government?**

A tenant administrator in Claude for Government can configure a new tenant through the tenant setup wizard or through the pages of the full admin portal. The two never disagree, because every wizard step writes to the same settings as its matching portal page. You can select **Continue later** at any moment to leave the wizard. The choice depends on how much control a task needs.

| Task | Where to do it |
|---|---|
| Give an organization seats in the first seat tier | The wizard's Seats and spend caps step |
| Control seats tier by tier | The full Seats page, after setup |
| Set an optional spend cap during setup | The wizard's Seats and spend caps step |
| Change a cap later | The tenant Billing page |
| Manage routing rules that match directory groups | The full Identity and access page |
| Test where one email address would land | The preview tool on Identity and access |

Seat tiers set each person's spend limits. The wizard displays a seat-count field for just the first of them, which is why finer allocation belongs on the Seats page.

Group-based placement carries a precondition. Directory groups arrive over SCIM, the connection through which an identity provider creates accounts automatically. Wait until the provider has pushed at least one group; from then on, the Identity and access page lets you add provisioning rules that place people by the groups they belong to.